**Same level, different amount of thinking**

An application can send an unchanged request to Claude Opus 5.6 and get a different amount of thinking than Claude Opus 5.5 gave, with no error to flag it. The five levels are shared between the two models, yet they don't mean the same thing on both. The setting involved is effort. Evaluate multiple levels on tasks from your own application, and use the shared default, `medium`, as the first trial.